A test delta "within noise of zero" has a specific meaning in the `/claude-api hillclimb` workflow for improving a Claude-powered app against an eval: the baseline and winner confidence intervals overlap, or a paired test over cases is not significant. When either holds, the final report says so plainly and recommends not merging the change. An honest statement that the score did not move, with ideas for what to try given more budget, helps the user more than a dressed-up marginal gain.